A new HTTP request for every event is the reason the Zoom plugin for Claude rates webhook delivery of Zoom events as higher in latency. A persistent connection is the reason it rates the alternative as lower. That lower-latency option is Zoom WebSockets, as set out in the WebSockets and webhooks comparison of the plugin's guide on retrieving meeting details and subscribing to events.